After twelve years at an auction house, the developer of its lot-description tool writes prompts in house shorthand: "Do the usual condition note, Band B tone." Staff understand this at once, but the drafts that come back miss the house style.

A useful way to prompt current Claude models is to think of Claude as a brilliant but new employee who lacks context on your norms and workflows. The more precisely you explain what you want, the better the result. "The usual" and "Band B" are exactly the context a newcomer lacks.

The key test is to show the prompt to a colleague with minimal context on the task and ask them to follow it. If they would be confused, Claude will be too. The developer hands the prompt to someone from accounts, notes each question they ask, and writes the answers into the prompt.